**Worked example: one pixel from YUV420 to BGR**

The Video SDK Windows guide in the partner-built Zoom plugin (Anthropic's knowledge-work-plugins repository) includes a function, `ConvertYUVToBitmap`, that turns a YUV420 buffer named `yuvData` into a 24-bit bitmap. This example follows the pixel at x = 10, y = 6 in a 640 by 480 frame.

*Locating the samples.* Y is read at `y * width + x`, which is 3,850. The index shared by U and V is `(y / 2) * (width / 2) + (x / 2)`, or 965. The U plane begins at `width * height` (307,200), so U sits at 308,165. The V plane follows at `width * height + (width/2)*(height/2)` (384,000), so V sits at 384,965.

*Converting the values.* Suppose that Y = 128, U = 100 and V = 150. The guide's BT.601 integer formulas are:

```cpp
int C = Y - 16, D = U - 128, E = V - 128;
int R = (298*C + 409*E + 128) >> 8;
int G = (298*C - 100*D - 208*E + 128) >> 8;
int B = (298*C + 516*D + 128) >> 8;
```

Here C = 112, D = −28 and E = 22, which gives R = 42,502 >> 8 = 166, G = 31,728 >> 8 = 123 and B = 19,056 >> 8 = 74.

*Writing the bytes.* With `rgbPtr` pointing at the locked bitmap memory, the address is `rgbPtr + y * stride + x * 3`, here `rgbPtr + 6 * stride + 30`. The code takes `stride` from the `Stride` property of the `BitmapData` object because it may include padding. Bytes go out in BGR order, the bitmap's format: 74, 123, 166.

Each channel is clamped to 0–255 as it is written. Y = 235 with V = 240 computes R = 434, which is stored as 255.